**Q: Which Zoom Meetings API endpoints handle H.323/SIP devices?**

There are four, grouped under the H323 Devices tag in the Meetings reference of the Zoom plugin for Claude. That file is `partner-built/zoom-plugin/skills/rest-api/references/meetings.md` in the GitHub repository anthropics/knowledge-work-plugins. Every path is relative to the base URL `https://api.zoom.us/v2`, and the name beside each path is its operation ID, the identifier the operation carries in Zoom's API Hub OpenAPI document.

```
GET    /h323/devices              deviceList
POST   /h323/devices              deviceCreate
DELETE /h323/devices/{deviceId}   deviceDelete
PATCH  /h323/devices/{deviceId}   deviceUpdate
```

Listing and creating use the collection path, while updating and deleting need a `{deviceId}`. These operations are separate from the Devices tag, whose paths start with `/devices`. Scopes are defined per operation, so check the API Hub operation page before implementing.